Full setup in the cold-start-interview skill of Anthropic's legal-clinic plugin (claude-for-legal repository) takes about 15 minutes. On top of the basics of practice area, jurisdiction and supervision model, it adds six things: the ethical-preconditions record, supervision flag triggers, document templates for each practice area drawn from the clinic's own filings, handbook content that feeds the `/ramp` student onboarding command, local court rules that feed `/draft`, and semester dates.